**Q: My TRES export produced no report, yet I saw nothing in the GraphQL `errors` array. Where should I be looking?**

Check for an `error` / `error_type` field in the tool's result. According to the `tres-report-create` skill in the TRES Finance plugin for Claude Code, the BFF (the TRES backend that receives the GraphQL queries) strictly validates variable types. A wrongly typed variable returns HTTP 400, and no report is created.

The `execute` tool of the `tres-mcp` MCP server surfaces that failure under `error` / `error_type` rather than in the GraphQL `errors` array, which the skill warns is easy to miss. Declaring `outputFormat` as `String` instead of `ReportOutputFormat` is one example of a wrong type.